Workload Identity Federation tokens for the Claude API are each scoped to exactly one workspace. The federation rule, which binds an identity provider to a service account, determines how that workspace is chosen. A rule enabled for a single workspace scopes the token to it. A rule enabled for all workspaces, or for more than one, requires the exchange request to set `workspace_id` to one of them, and the exchange fails without it. The exchange fails as well when the service account isn't a member of the token's workspace.